Mei's hotel search takes a moment to fetch results. In the meantime her card in the Claude conversation shows a spinning circle, and then the layout jumps abruptly when the listings arrive.

Her search is an MCP App, an interactive interface that Claude displays in the chat, and the recommended loading state is a skeleton screen: placeholder shapes shown while content loads. The skeleton should match the layout structure of the final content so that the swap is smooth. Spinners should be avoided for inline content, because skeletons feel more native.

If each of Mei's results has a photo, a name, and a price, her skeleton should put a placeholder in each of those positions, arranged as the finished listing will be. The real data then takes their place.